"Should we keep the install credential in the password vault in case the service needs it later?" asks a developer at a ski resort, whose lift-maintenance assistant reaches internal MCP servers through an MCP tunnel in Claude Enterprise. Setup passed ten minutes ago.

The credential is the tunnel's setup token, and keeping it alive brings risk with no benefit to the running stack. A running install doesn't need the token. Meanwhile, anyone who holds it can add a certificate authority (CA) to the tunnel or revoke one, and that power lasts until the token is revoked or expires. A forward proxy that intercepts TLS can read any setup token too.

So the token should be revoked as soon as setup passes. The developer asks an Owner, who opens the tunnel's page and revokes it under **Setup tokens**. If several setup tokens were created, each one needs revoking.